"You don't need Managed Agents to start," wrote Anthropic's Shahboz Ibragimov in October 2026. His advice was to begin in Claude and switch to Claude Managed Agents when the agents outnumber what a person can comfortably track. He had followed that order himself. Instructions for each job lived in a skill, a scheduled task ran each skill so that he didn't have to, and learnings from every skill went into a shared laptop folder used as a knowledge base. Those three pieces made up the Claude prototype of his entire fleet.